The policy-redraft skill in the regulatory-legal plugin (anthropics/claude-for-legal) tells Claude to begin by loading this file, which holds the policy library index and the practice profile:

```
~/.claude/plugins/config/claude-for-legal/regulatory-legal/CLAUDE.md
```

Claude is then to gather three required inputs: the gap, the current approved policy text and the rule text. When any of the three is missing, the skill's instruction is to "ask — don't infer."